# How far a human verdict can move a Security posture rating

In Anthropic's Compliance API, each security control in the Security posture response has a `status` (the reason for its result) and a `rating` (the result). An attestation is a person's recorded verdict on a control, with the value Completed, Accepted risk or Failed. Each value changes the result differently, and only while it is in effect.

**The baseline.** Without an attestation, an automatic control follows its check. A passing check gives `passed`, `matches_profile` or `exceeds_baseline`, all rated `passed`, and a failing check gives `failed` or `review`, both rated `failed`. A manual control has `not_attested`, or `attestation_not_enabled` if nobody is able to attest, and both carry the rating `not_attested`.

**Accepted risk can lift either kind.** A manual control becomes `attested_accepted_risk`, and an automatic control with a failing check becomes `failed_check_accepted_risk`. Both are rated `passed`, and the attestation appears in the response. While the check passes on the accepted value, the check's own status stands and `attestation` is `null`.

**Completed lifts only manual controls.** There it yields `attested_completed`, rated `passed`, with the attestation visible. On an automatic control it is hidden in every case. A passing check keeps its status, and a failing check reports `failed`, even where the check alone would say `review`. The rating stays `failed`, although the Security posture page displays Passed.

**Failed pulls down and stays hidden.** The value `control_failed` sets both `status` and `rating` to `failed` on a manual control and on an automatic control whose check passes. An automatic control that already fails keeps the status its check gives, rated `failed`. The `attestation` field is `null` throughout, because the response never returns a Failed attestation.